A physics graduate student copied his lab's agent setup to a new workstation and typed in the location of Claude Code by hand. Now the Claude Agent SDK reports that it found something there but couldn't start it.

In both the Python and TypeScript SDKs, the usual cause is a resolved path that points at something that can't run: a text file, a directory, or a file without execute permission. Python raises a `CLIConnectionError` reading `Failed to start Claude Code: <detail>`. TypeScript messages include `Claude Code executable at <path> exists but failed to launch`.

He should confirm that the configured path, `cli_path` in Python or `pathToClaudeCodeExecutable` in TypeScript, points at the `claude` executable itself and that the file has execute permission. In TypeScript there is one more check: the directory set in the `cwd` option has to exist.